**One contract, three places: schema, struct and result in a Claude tool written in Go**

A custom tool on the Claude Messages API is a function that Claude can ask your program to run. In a hand-written loop with the Anthropic Go SDK, the tool appears in three places, and they must agree with one another.

The first is the definition. An `anthropic.ToolParam` carries a name, a description and an input schema. The schema is written as nested maps, so defining it takes no struct tags. `anthropic.MessageNewParams.Tools` accepts only `anthropic.ToolUnionParam` values, so a pointer to the definition is placed in the `OfTool` field.

```go
areaTool := anthropic.ToolParam{
    Name:        "area",
    Description: anthropic.String("Compute the area of a rectangle"),
    InputSchema: anthropic.ToolInputSchemaParam{
        Properties: map[string]any{
            "width":  map[string]any{"type": "integer"},
            "height": map[string]any{"type": "integer"},
        },
    },
}
tools := []anthropic.ToolUnionParam{{OfTool: &areaTool}}
```

The second is the decoder. Here tags do matter: each `json` tag repeats a property name from the schema. The arguments arrive unparsed, since `block.Input` is a `json.RawMessage`, and the raw string from `variant.JSON.Input.Raw()` goes to `encoding/json`.

The third is the answer. `anthropic.NewToolResultBlock(toolUseID, content, isError)` ties the output to the call through `block.ID`, which is the `tool_use_id`. Its last argument is `false` when the call succeeded.

```go
toolResults := []anthropic.ContentBlockParamUnion{}
for _, block := range resp.Content {
    switch variant := block.AsAny().(type) {
    case anthropic.ToolUseBlock:
        var in struct {
            Width  int `json:"width"`
            Height int `json:"height"`
        }
        if err := json.Unmarshal([]byte(variant.JSON.Input.Raw()), &in); err != nil {
            log.Fatal(err)
        }
        toolResults = append(toolResults,
            anthropic.NewToolResultBlock(block.ID, fmt.Sprintf("%d", in.Width*in.Height), false))
    }
}
```

This block belongs after a check that the response stopped with `tool_use`. When it has collected at least one result, all of them travel in a single user turn built with `anthropic.NewUserMessage(toolResults...)`.